**Where `search_result` blocks may appear in a Claude Messages API request**

A `search_result` block is a content block in the Claude Messages API that carries a piece of your own content, labeled with a `source` and a `title`, so that Claude can cite it in a retrieval-augmented generation (RAG) application. Four placement rules govern these blocks.

The first rule concerns roles. Search results belong to the user side of the conversation: they go directly in a user message or inside a tool result, which is itself part of a user message. An assistant message that contains a search result is rejected.

The second rule is permissive. At the top level of a user message, a search result can share the content array with any other kind of block. A typical request places a `text` question after the results, and image or document blocks can be added in the same manner.

Tool results follow a tighter third rule. Once a `tool_result` content array holds one `search_result`, every block in that array has to be a `search_result`. An array that combines search results with another block type produces a validation error.

The fourth rule applies inside the block. The `content` array of a search result takes text only, so images and other media cannot be nested there.

The second and fourth rules together settle a common case. When a user asks about a screenshot and your application has already retrieved a relevant help article, the image goes beside the search result as its own block in the user message. The article text goes within the search result.